"I just made it, and the call succeeded. Where did it go?" A developer building an audio-guide writer for a museum has created an agent through the SDK against the team's self-hosted Claude Managed Agents server. He opens the Claude Console in his browser to check the configuration, sees no such agent, and is about to run the script again.

Nothing failed, and he is looking in the wrong place. A self-hosted Claude Managed Agents server has its own database, and the resources created on it don't appear in the Claude Console. They are viewed in the console on the server itself, which is where he should check the new agent. Onboarding notes and bookmarks that send teammates to the Claude Console to inspect the museum project's resources need to point to the server's console instead.